**Should I overwrite the running result with the real one?**

*My instinct from ordinary tool use on the Claude Messages API is one result per call, so I planned to swap out the `status: "running"` block once the output is ready.*

Append instead of swapping. With async tools, the running result stays in `messages`, in the `user` message right after the call, and the final result goes in a later `user` message. The history then has two blocks with the same `tool_use_id`:

```json
{ "type": "tool_result", "tool_use_id": "toolu_01", "content": "Started job 12. The tests are still running.", "status": "running" }
```

```json
{ "type": "tool_result", "tool_use_id": "toolu_01", "content": "227 passed, 1 failed: test_login" }
```

The first opened the async call and the second ends it. Claude Opus 4.8 and newer models accept this, with no beta header.